Separate federation rules, each matching a single Azure managed identity, are preferred to a shared rule that authorizes several. A federation rule is the Anthropic record that determines which Microsoft Entra tokens can be exchanged for Claude API access tokens under Workload Identity Federation. Giving every identity its own rule, with `claims.oid` set to that identity's full object ID, means you can revoke one workload's access and leave the remaining workloads unaffected.